# How to inspect a revocation response from the shell

A manual call is a quick way to see what the Claude Platform OAuth revocation endpoint (beta) returns when an unlink fails. Capture the status and the body separately, because either one might carry the meaning. `$ASSERTION` is a client assertion, the short-lived JWT that your identity provider signs.

```bash
status=$(curl -s -o body.txt -w '%{http_code}' \
  https://auth.claude.com/v1/oauth/revoke \
  --data-urlencode "client_id=$CLIENT_ID" \
  --data-urlencode "client_assertion_type=urn:ietf:params:oauth:client-assertion-type:jwt-bearer" \
  --data-urlencode "client_assertion=$ASSERTION" \
  --data-urlencode "connection_id=ocon_01HV9Z")

echo "$status"
jq -r '.error | type' body.txt 2>/dev/null || echo "not JSON"
```

1. **If `jq` prints `string`,** you have the common refusal: HTTP 400 with `error` and `error_description`. Act on the error code.
2. **If a refusal prints `object` or `not JSON`,** it carries only a status, so act on `$status`.

For status-only refusals:

- `400`: a parameter exceeded its length limit. Fix the request; repeating it is pointless.
- `429`: your IP address sent too many failed requests. Back off and retry.
- `500`: `auth.claude.com` failed to process the call. Back off and retry, then contact Anthropic support or your account team if it persists.
- `501`: the endpoint is turned off. Don't retry; contact support or your account team.
- `503`: the call didn't finish. Back off, obtain a new `$ASSERTION`, and send the same parameters again.

A `400` alone is therefore ambiguous until you look at the type of `error`.

The pushed authorization request (PAR) and token endpoints need the same string test, though their status rules differ. They drop the usual body, and might not send JSON, for an overlong parameter, an unknown `grant_type`, rate limiting, or an outage.